`%APPDATA%\Anthropic` is the default folder on Windows for profiles saved by the Anthropic CLI's `ant auth login`. Linux and macOS default to `~/.config/anthropic/`, except that `ant` uses `$XDG_CONFIG_HOME/anthropic` there when `XDG_CONFIG_HOME` is set. The variable `ANTHROPIC_CONFIG_DIR` determines the location. Within it, each profile has two files: `configs/<profile>.json` holds the settings and `credentials/<profile>.json` holds the tokens.